Before each nightly run, an operations engineer wants one log line saying how many tokens the usage notes from connected MCP servers take up. Her first attempt crashed on a session where no server sent any notes.

With the TypeScript Agent SDK she can read the figure from `getContextUsage()`, whose `categories` list has a row with the `id` `mcp_instructions`. That row counts MCP server instructions, the notes that connected servers supply and Claude Code adds to context. The `id` field needs Agent SDK v0.3.304 or later.

```typescript
// q is the Query object that query() returned
const usage = await q.getContextUsage();
// undefined if no connected server supplies instructions
const row = usage.categories.find((c) => c.id === "mcp_instructions");
```

The crash came from the empty case: `row` is `undefined` when no connected server supplies instructions, so she checks it before reading `row.tokens`.